`events.stream()` comes first and `events.list()` second in a lossless reconnect to a Claude Managed Agents session. Once the stream call is awaited, the stream is open and buffering server-side. The client then iterates the history, and only after that tails the live stream. In TypeScript, the skeleton looks like this:

```ts
const stream = await client.beta.sessions.events.stream(session.id)

for await (const event of client.beta.sessions.events.list(session.id)) {
  // history pass
}

for await (const event of stream) {
  // live pass
}
```

An event can appear in both passes, so the client dedupes on event ID.